**How to bring a Jam recording into Claude**

Jam records the screen and collects automatic context for issues. Its Claude Marketplace listing describes Jam's MCP, the connection between Jam recordings and developer tools, and the steps below follow that description.

1. Open the Jam listing at claude.com/marketplace/plugins/jam.
2. Select the "Add to Claude" button, which opens in a new tab.
3. Take the Jam link for the recording of the issue.
4. Drop that link into Claude. According to the listing, the entire recording arrives pre-packaged, with video, console, network and logs included.

Claude is not the only place that accepts the link. The listing names three other destinations for the same action: VS Code, Cursor and Windsurf. It sums up the arrangement by calling Jam's MCP "the fast lane between Jam recordings and your dev tools."

Six tools come with Jam's MCP, and their exact names are:

- `getDetails`
- `getConsoleLogs`
- `getNetworkRequests`
- `getScreenshot`
- `getUserEvents`
- `analyzeVideo`

Five of these names begin with `get`, and `analyzeVideo` is the one exception. Several of the names echo the contents of the pre-packaged recording: `getConsoleLogs` refers to console logs, `getNetworkRequests` to network requests, and `analyzeVideo` to video.